# Frequently asked questions: status and availability of MCP tunnels on Claude Platform

**What do I get from a tunnel?**
A link between a Claude Platform workspace and Model Context Protocol (MCP) servers that run in your private network. With it, Claude Managed Agents and the Messages API can call those servers.

**Can I start using it today?**
The feature is a research preview on the Claude API, and access is granted by request. The form is at claude.com/form/mcp-tunnels.

**What does Anthropic promise about reliability?**
Tunnels are offered "as-is", with no commitment on uptime, support or continuity. The transport underneath comes from a third-party network provider, Cloudflare, which makes no availability commitment for it. Anthropic may change or discontinue MCP tunnels at any time.

**Which beta header applies?**
`mcp-client-2026-11-21`.

**Is tunnel traffic covered by zero data retention?**
No. MCP tunnels on Claude Platform are a research preview and are not eligible for zero data retention (ZDR).

**Which models work with a tunnel?**

| Family | Supported model IDs |
| --- | --- |
| Fable | `claude-fable-5-2`, `claude-fable-5-1`, `claude-fable-5` |
| Mythos | `claude-mythos-5-2`, `claude-mythos-5-1`, `claude-mythos-5`, `claude-mythos-preview` |
| Opus | `claude-opus-5-6`, `claude-opus-5-5`, `claude-opus-5`, `claude-opus-4-8`, `claude-opus-4-7`, `claude-opus-4-6`, `claude-opus-4-5-20251101` |
| Sonnet | `claude-sonnet-5-6`, `claude-sonnet-5-5`, `claude-sonnet-5`, `claude-sonnet-4-6` |
| Haiku | `claude-haiku-5-5`, `claude-haiku-4-5-20251001` |